Sofia maintains a monorepo with a dozen packages. Claude Code changes into `packages/checkout` to run tests, and a later command written for the repository root runs from the wrong folder. Her workaround has been to keep typing reminders to go back to the top first.

The environment variable `CLAUDE_BASH_MAINTAIN_PROJECT_WORKING_DIR` removes the need for reminders. It makes Claude Code return to the original working directory after each Bash or PowerShell command in the main session. A command can still move into a subfolder, and the next one starts from the directory she began in.

Sofia can set the variable in her shell before launching `claude`, where it lasts for that terminal session. Placing it under the `env` key of a `settings.json` file applies it every time `claude` runs.